A trade reporter is writing about why big companies choose to work with AI labs. Her draft lacks a direct quotation from someone at a customer company about when that intention took shape.

She finds one in Anthropic's customer case study on Travelers, "Deepening risk expertise through AI." Lefebvre, speaking for Travelers, says: "From the very beginning, we wanted to partner with leading AI organizations." The remark places the wish for such partnerships at the start of the effort. It sits in the case study's background, directly before the account of January 2026, when Travelers gave Claude assistants to nearly 10,000 engineers, data scientists, analysts and product owners.

The reporter uses the sentence word for word, credits it to Lefebvre of Travelers, and notes that Anthropic published it.